**Question:** Zero spans from the Anthropic SDK. Checklist?

**Answer:** Three checks for OpenTelemetry tracing:

1. **Order.** The tracer provider, which creates spans and passes them to your exporter, has to be registered before the first SDK call you want traced. In Python, run `trace.set_tracer_provider(provider)` ahead of any `client.messages.create(...)`.
2. **Installation.** Install or upgrade to the latest SDK release, for example `pip install --upgrade anthropic` or `npm install @anthropic-ai/sdk@latest`, and add the OpenTelemetry SDK if your application lacks it.
3. **Environment.** Confirm that `ANTHROPIC_OPEN_TELEMETRY` hasn't been set to `false`, because that value turns spans off.

A console exporter lets you confirm that spans appear before you connect an observability platform.